The migration schedule at a warehouse-labeling vendor reads: sign Anthropic's agreement Monday, move unqualified clients out of the shared Google Cloud project the following month. The project uses Claude Models on Google Cloud (Google managed).

The order should be reversed. On that platform, on Amazon Bedrock and on Microsoft Foundry, zero data retention (ZDR) can cover the whole project, AWS account or Azure subscription. It can turn on any time after the Platform Zero Data Retention terms are accepted. End customers (client companies) who aren't eligible but already use the covered models there could end up with ZDR.

The vendor moves their traffic before accepting. Had it already accepted, it would move them right away. One exception applies: if Anthropic gave a later date for a specific model, that model's traffic can be moved by that date instead.